# FAQ: what the Anthropic TypeScript SDK does without being told

**Must I add an `anthropic-version` header to Claude API calls?**
No. The SDK attaches it to requests automatically, using the API version that corresponds to the SDK's major version. A per-request override is possible by passing `{ headers: { "anthropic-version": "My-Custom-Value" } }` as the second argument to a method such as `client.messages.create()`. Doing so might leave the SDK's types incorrect and cause other unexpected or undefined behavior.

**Does a list call hand back everything?**
Claude API list methods are paginated, meaning results arrive in pages. Iterating with `for await ... of` makes the SDK request further pages whenever they are needed:

```typescript
for await (const messageBatch of client.messages.batches.list({ limit: 20 })) {
  console.log(messageBatch);
}
```

The loop visits items from every page, beyond the first.

**How much does a fresh client log?**
The default level is `'warn'`, which prints warnings and errors. Two levels are louder: `'info'` adds info messages, and `'debug'` adds debug messages on top of those. Two are quieter: `'error'` prints errors alone, and `'off'` prints no log messages.

**Will `'off'` make the SDK completely silent?**
Not quite. Deprecation warnings can show up at every level, `'off'` included. Warnings about a deprecated model or a deprecated `thinking` setting go through `console.warn`, and they take that route even when the client has a custom logger.